Every Monday, a developer at a car rental firm takes a screenshot of an admin page and compares it with last week's, hoping to notice changes to the private link between Claude and the fleet database.

Because the link is an MCP tunnel in Claude Enterprise, the Compliance API, if turned on, can drive alerts instead. Five activities matter:

| Activity | Meaning |
| --- | --- |
| `tunnel_certificate_added` | A certificate authority (CA) was added |
| `tunnel_certificate_revoked` | A CA was revoked |
| `tunnel_token_minted` | A connect or setup token was created |
| `tunnel_token_revoked` | A connect or setup token was revoked |
| `tunnel_archived` | A tunnel was archived |

These alerts shouldn't be the only safeguard. After setup and on a schedule, the developer still prints each install's CA fingerprint and compares the list with **Certificates** on the tunnel's page.